# Lab exercise: point an organization-scoped key at one workspace

**Goal.** Manage Claude Managed Agents on the Claude API with the Anthropic Terraform provider, using a service account key that is scoped to the organization rather than to a single workspace.

**Step 1: see the starting limit.** With only `organization_id` in the provider block, such a key counts as organization-level and can't manage Managed Agents resources. Personal keys scoped to the organization share this limit.

**Step 2: add the workspace.**

```hcl
provider "anthropic" {
  organization_id = "00000000-0000-0000-0000-000000000000"
  workspace_id    = "wrkspc_00000000000000000000000"
}
```

The key now acts in the named workspace and the limit is lifted. If the key can't use that workspace, the provider stops with an error. Managing workspaces themselves is a separate matter: the key's user or service account needs the admin organization role for that.

**Step 3: declare the lasting setup.** Add an `anthropic_beta_agent` and an `anthropic_beta_environment`. Extend them as needed with `anthropic_beta_vault`, `anthropic_beta_vault_credential`, `anthropic_beta_memory_store`, `anthropic_beta_memory`, `anthropic_skill` or `anthropic_beta_deployment`. These are created once in the provider's workspace and outlast individual sessions.

**Step 4: check beta headers.** The `beta_` types call beta APIs. Leave out headers that every call to the API needs, since the provider supplies them. If an argument you use needs its own beta header, list that header in the type's `betas` argument, where the type has one.

**Step 5: clean up with care.** Destroying the agent archives it permanently, deployments included. Move a deployment to a new agent first if you want it to survive. Where deletion protection is on, as it is by default for some resources, destroy stops with an error.